**Q: I read that the Claude Agent SDK hosting recipe keeps the same container image whether you run locally or on Kubernetes. True?**

True. Recipe 07 of the Claude Agent SDK cookbook in anthropics/claude-cookbooks, "Hosting Your Agent", keeps the agent code, container image and HTTP interface identical across three tiers of operational maturity. The agent being deployed is the research agent from recipe 00. Docker is the first tier, offering local and single-VM hosting for the dev loop and internal tools. Modal comes second, as managed serverless hosting with a URL and scale-to-zero. Kubernetes is the third, for multi-tenant deployment in your own cluster. The notebook is `07_Hosting_the_agent.ipynb`, and the companion code lives in `hosting/`.